A 404 response to an installation-setting write in a Claude Enterprise organization can come from who owns the Plugin. Plugins owned by a member have shares in place of installation settings, while Plugins owned by the organization hold installation settings for the organization or for an RBAC Group. For that reason, the Claude Plugins API answers 404 when a member-owned Plugin's ID is sent to Set Plugin Installation Setting.